**Prerequisites for prompt engineering with Claude**

Prompt engineering with Claude has three prerequisites, as given in the evaluation answers of the Claude Cookbook guide "Retrieval augmented generation" (July 2, 2024). The first is a clear set of success criteria. The second is a way to test empirically against those criteria. The third is a first draft prompt, which the engineering work then improves. All three should be in place before the work begins.